**Q: Since Enterprise Frontier Safeguards carries a beta label, I assumed our normal contract with Anthropic doesn't cover it yet. True?**

No. Enterprise Frontier Safeguards is in beta, but you still use it under your agreement with Anthropic. Examples of that agreement are the Internal use only terms, the Commercial Terms of Service (https://www.anthropic.com/legal/commercial-terms), and the Service Specific Terms (https://www.anthropic.com/legal/service-specific-terms).

Those three are examples and not a complete list, so check which agreement your own organization has with Anthropic. Do that before you build on the beta, for instance before connecting your tools to the Safety Cases API, the beta interface for listing, reading, and responding to Safety Cases over HTTP.